`frameDomains` is where the developer of an MCP App declares the origin of an embedded site, meaning a website shown in an `<iframe>` inside the app's view in Claude. The declaration is one of two developer tasks. The other is setting the `frame-ancestors` header on the site itself. Neither step is enough without Claude, which also has to allow that origin for the connector before the site loads.